The `Authorization` header is where the example request for Get Chat Project Usage (`GET /v1/organizations/analytics/apps/chat/projects`) puts the API key. Its value is the word `Bearer` followed by the key, which the curl example reads from an environment variable:

```bash
-H "Authorization: Bearer $ANTHROPIC_API_KEY"
```

This beta Claude API endpoint requires that the key have the `read:analytics` scope, and it serves organizations on a Claude Enterprise plan.